**Same privacy terms for every Anthropic Interviewer session?**

*Did one interview in December 2025 and another after March 23, 2026. One set of data rules for both?*

Look them up separately. Anthropic Interviewer, the research survey tool on Claude Free, Pro and Max, has its data handling described by when a session was completed. One Anthropic Privacy Center article explains how responses are collected and used for sessions completed in December 2025. Sessions completed after March 23, 2026 are covered by a different article. Read the December 2025 article for your first interview and the separate one for your second, since each applies to its own period.